On a federation rule, `workspace_id` selects the workspace (`wrkspc_...`) whose quota, billing and rate limits apply to tokens minted under that rule in Claude Platform's Workload Identity Federation. The workspace must belong to the same organization, and the rule's target service account must be a member of it. Creating a rule requires the field unless the boolean `applies_to_all_workspaces` is `true`, which enables the rule in every workspace of the organization.